A weather-history site keeps a 14 GB archive of station readings and a helper binary compiled for ARM. Its developer wants an agent to unpack the archive and summarize the data in a cloud sandbox of Claude Managed Agents (beta), which is an isolated Linux container on Anthropic-managed infrastructure. The specifications for `cloud` environments show two mismatches:

| Property | Value |
| --- | --- |
| Operating system | Ubuntu 24.04 LTS |
| Architecture | x86_64 (amd64) |
| Memory | Up to 8 GB |
| Disk space | Up to 10 GB |
| Network | `unrestricted` or `limited` |

The archive exceeds the 10 GB disk, so the work has to go in smaller batches, each also processed within 8 GB of memory. The helper needs an x86_64 build suited to Ubuntu 24.04. Downloading the batches involves the network mode, which is set on each environment.